Long conversations on the Claude API invite both shrinking the history, through context editing or compaction, and no longer re-sending it. If one choice shuts out the other, the right test is a head-to-head: time each option and compare. A search over multiple latency levers places them in competing combinations. The re-send-avoiding option here is the message thread, under which calls after the first carry only new messages.